**Starting a TypeScript-based MCP reference server**

A Model Context Protocol (MCP) reference server written in TypeScript can be started with a single command that names its package and one exact version. The tool for this is `npx`, shown here with Memory, the knowledge graph-based persistent memory server:

```bash
npx -y @modelcontextprotocol/server-memory@2.2.2
```

The `@2.2.2` suffix is the version pin, which should always be present. It leaves the package's dependencies unpinned, and it needs updating when a security fix comes out. The npm page of the package shows the current version.